Gabriel is debugging an inference gateway and needs the full requests that went to the model, but the long ones in his logs are missing their ends.

He captures them with the `rawApiBodies` category in the OpenTelemetry export of Claude Desktop on third-party (3P), which by default cuts each body at 61,440 characters in the Claude and Code tabs. To get whole bodies, he finds the events where `body_truncated` is `"true"`, takes the largest `body_length` among them, and sets `otlpAttrMaxChars` slightly above it. The key accepts 256 to 15,000,000 characters.

Two checks come first. His backend must accept attribute values of the new length. His collector's request size limit must be a few times the size of the longest body, because one export request can carry several bodies. The key also counts characters while the collector counts bytes, and one character can use more than one byte.